**I'm designing a coding setup on Claude Managed Agents with a lead, reviewers and a test writer. Who does what, and in which order?**

In the specialist pattern for Managed Agents (beta) multiagent sessions, the lead, which is the coordinating agent, makes the code change itself. It then sends one review brief to several read-only reviewer threads for independent passes, and gives a test writer a self-contained brief.

Once the reports arrive, the lead removes duplicate findings and checks every remaining one against the code. The fix and the summary stay with the lead too. All agents in the session share the container and filesystem, so a reviewer's brief can be the changed file paths and the invariants that must hold. The test writer's brief can be the module path, the behavior to pin down and the test command.